`schema.sql` defines the tables, views and triggers of the Contract Reasoning database in Anthropic's experimental Claude for Healthcare plugin. It lives in `servers/documents/` with the rest of the local server's source. Citations are verified against `documents.content` at insert time, and for exact citations this happens through the schema's triggers. Once inserted, citations are immutable.